**We have an internal MCP server with no login at all. Any reason not to point a Claude Enterprise tunnel route at it for a quick trial?**

Yes, leave it unrouted. A route on a Claude Enterprise MCP tunnel maps a name to an internal host and port, and it exposes each path on that host and port. The exposure isn't limited to Claude: any process that can reach the tunnel's proxy gets the same paths.

For that reason, route only to MCP servers that require OAuth. The one other valid target is their authorization server, when sign-in needs it, which is the case if that server is inside your network or its source-IP allowlist blocks Anthropic. Make the server require OAuth first, and then add the route.